**`textContent` in the mcp-builder sample handler**

`textContent` is the string that the sample search handler in the Node/TypeScript guide of Anthropic's mcp-builder skill (MCP TypeScript SDK v1) returns as text, and its form depends on `params.response_format`. For Markdown, the handler builds a heading, a line counting results found and shown, and a section per user with the name followed by the ID in parentheses. For JSON, it serializes the `output` object with `JSON.stringify(output, null, 2)`.

```typescript
let textContent: string;
if (params.response_format === ResponseFormat.MARKDOWN) {
  const lines = [`# User Search Results: '${params.query}'`, "",
    `Found ${total} users (showing ${users.length})`, ""];
  for (const user of users) {
    lines.push(`## ${user.name} (${user.id})`);
    lines.push(`- **Email**: ${user.email}`);
    if (user.team) lines.push(`- **Team**: ${user.team}`);
    lines.push("");
  }
  textContent = lines.join("\n");
} else {
  textContent = JSON.stringify(output, null, 2);
}
```